**Deleting is what removes a session transcript**

Removing a session transcript in Claude Managed Agents (beta) is up to you: it persists until deleted, because a session is a stateful resource. Developers connecting agents to Model Context Protocol (MCP) servers should also know the eligibility terms for zero data retention, abbreviated ZDR. Self-hosted Managed Agents under Legacy ZDR are the sole eligible case. In every other setup, the MCP connector is not eligible for ZDR.